An unchanged prompt counts as more tokens after a migration to Claude Sonnet 5, by about 30%. The cause is the new tokenizer that `claude-sonnet-5` uses, which turns identical text into a larger number of tokens. No single percentage holds for every application, since content and workload shape determine the real growth, so earlier token estimates should not be carried over as is.